`limit` on `GET /v1/compliance/activities`, the Activity Feed of Anthropic's Compliance API, controls page size. It defaults to 100 and accepts values up to 5,000. The activities come back newest first, and activity ID decides the order of entries whose `created_at` values are equal.

```bash
curl --fail-with-body -sS \
  "https://api.anthropic.com/v1/compliance/activities?limit=500" \
  -H "x-api-key: $ANTHROPIC_COMPLIANCE_ACCESS_KEY" \
  -H "anthropic-version: 2026-10-21"
```